**Q: Can I just tell it "go ahead" and have the supplier decision logged?**

That won't do it. Claude for Manufacturing's `supplier-quote-request` skill records a sourcing decision only when the buyer states it, after the bid comparison was on screen, naming a supplier that appears on it. *"Go with Example Finishing at both breaks"* qualifies. Generic continuation does not: "go ahead," "do what you think," or "pick the cheapest" said before any comparison was shown. For those, the skill has Claude respond with the comparison and the next-step question, which asks whether to pursue a supplier, look into the alternatives, or ask the suppliers to clarify.